A platform engineer named Yusuf maintains a shared HTTP wrapper that every team at his company uses to reach Anthropic. He is adding a helper that removes retired key configurations and is filling in a table of which headers each call needs. He isn't sure whether the version header is mandatory here or what value to put in it.

For Delete External Key, the beta organization endpoint of the Claude API that deletes an external key config, `anthropic-version` is an optional string header. Yusuf can mark it optional in his table. The example requests for the direct Claude API, Claude Platform on AWS and Google Cloud (Anthropic managed) all send it, with the value `2026-10-21`:

```bash
curl https://api.anthropic.com/v1/organizations/external_keys/$EXTERNAL_KEY_ID \
    -X DELETE \
    -H 'anthropic-version: 2026-10-21' \
    -H "Authorization: Bearer $ANTHROPIC_API_KEY"
```

His wrapper can send that same value on this call.